A logistics developer named Tomas received an address from the team that runs his company's fleet-tracking service, and it starts with `wss://`. He tried `claude mcp add --transport ws` to connect Claude Code to it and got nowhere.

The `wss://` prefix marks a WebSocket MCP server, a Model Context Protocol server that holds a persistent two-way connection. The `--transport` flag of `claude mcp add` doesn't accept `ws`, so that command can't add it. Tomas can configure the server in `.mcp.json`, or pass its configuration to `claude mcp add-json`:

```bash
claude mcp add-json socket-server \
  '{"type":"ws","url":"wss://mcp.example.com/socket","headers":{"Authorization":"Bearer YOUR_TOKEN"}}'
```

Authentication for WebSocket servers in Claude Code is header-only, so his token goes in `headers` as a static value, or is generated at connect time with `headersHelper`. A setup that needs OAuth should use an HTTP server instead.